**Q: Claude Opus 4.7: when do I use low, medium or high effort?**

Effort, set with `output_config.effort` on a Messages API request, controls how many tokens Claude spends on a response. On Claude Opus 4.7, those three levels divide up like this:

* `low` is efficient, but it fits short tasks with a tight scope best. When the task has several sections, put an explicit checklist in the prompt.
* `medium` is the setting for an average workflow, where you want good results while bringing costs down.
* `high` serves advanced use cases that still have to weigh intelligence against token consumption. It is often where quality and token efficiency balance best.

A four-section report at `low` therefore needs a checklist naming each section, while an everyday cost-conscious job belongs at `medium`.